**I have a federation rule's ID. How do I look at that one rule in the Claude API, and how do I change it?**

Put the ID into the rule's own path, `/v1/organizations/federation_rules/{federation_rule_id}`. Reading the rule is a `GET`, and changing it is a `POST` to that same path:

```
GET  /v1/organizations/federation_rules/{federation_rule_id}
POST /v1/organizations/federation_rules/{federation_rule_id}
```

These are part of the Claude API's workload identity federation (WIF) endpoints, so both calls require an OAuth access token with the `org:admin` scope. Get it with `ant auth login --scope org:admin` or through a workload identity federation rule, since Admin API keys are not accepted.